# Auditing a codebase for settings that Claude Fable 5.2 affects

Before upgrading from Claude Fable 5.1, search your repository and configuration for three things. The first two are the tool configurations that can need edits, and the third is any logic that moves a conversation between models.

## Search 1: `computer_20251124`

Each match is a declaration of the earlier computer use tool. Note which platform that code path calls. If it's Amazon Bedrock, no switch is required. Anywhere else, replace the declaration with `computer_toolset_20260801`, since Claude Fable 5.2 answers the old tool with a 400 error there.

## Search 2: the advisor tool's `model` value

The advisor tool pairs an executor, the model using the tool, with an advisor model named in the tool's `model` setting. For every path whose executor will be Claude Fable 5.2, compare the value with this list:

- `claude-fable-5-2`: allowed.
- `claude-mythos-5-2`: allowed, though Claude Mythos 5.2 is available only to organizations verified through Anthropic's verification programs.
- Any other ID, including `claude-fable-5-1`: must be changed to one of the two above.

## Search 3: routers and fallbacks

Look for code that selects a model per turn or retries a request on a different model. That includes your own retry logic, the SDK middleware for refused requests, and server-side fallback through `fallbacks: "default"`, which is in beta on the Claude API and Claude Models on Google Cloud (Anthropic managed). Write down each switch as a pair of models, from and to. Most models can't read the thinking blocks that hold Claude Fable 5.2's reasoning, so confirm for each pair whether the reasoning is preserved. One answer is already known: Claude Fable 5.2 to Claude Fable 5.1 drops the blocks and reports no error.